Registering and activating a customer-owned bucket involve no workspace, so an approval error at either step speaks about your organization's approval. These Admin API steps for External Storage (Enterprise Frontier Safeguards, in beta) can return the same two approval codes as the attach request. One is `grant_required`. The other covers a moment when Anthropic's approval couldn't be checked: it's a 503 whose `Retry-After` header states how many seconds to wait before resending the same request, and its code is `authorization_check_unavailable`.